`if not calls:` is the branch of Anthropic's Python async tools loop (Claude Messages API) that handles a response with no `tool_use` blocks. It doesn't exit while a slow call is running:

```python
calls = [block for block in response.content if block.type == "tool_use"]
if not calls:
    add_response(response.content)                  # store the response
    late_results = take_finished(MAX_IDLE_SECONDS)  # wait up to the idle limit
    if not late_results:
        return
    add_results(late_results)                       # put them in a user message
    continue
```

The next request delivers the late results, meaning the final outcomes of calls answered earlier as running. The loop returns only when none arrives.